Priya is a liver immunologist with a spreadsheet of gene expression results and no bioinformatician free for six weeks. She knows the biology well, but writing analysis scripts and reading through stacks of papers would eat the time she wants to spend thinking about mechanisms.

Claude fits here as a research partner for genomic data analysis. It analyzes gene expression data to identify patterns and helps form testable hypotheses about biological mechanisms. The division of labor is the point: Claude takes on the computational bioinformatics and the literature synthesis, while Priya supplies the domain expertise.

To start, she shares her genomic data with Claude and describes what she wants to explore. Claude's ability to process large datasets and search scientific literature, paired with her knowledge, moves the work from raw data to validated hypotheses in a fraction of the manual time.